Generation and signing of the SDK's JSON Web Token (JWT) belong on a secure backend endpoint when the Zoom Meeting SDK is integrated into an Electron app, and the SDK secret should stay off the client. Both points come from the Electron Setup Guide in the partner-built Zoom plugin, held in Anthropic's knowledge-work-plugins GitHub repository. The instruction about the secret is the first of three items under that guide's "Security baseline" heading.